Before tightening the spend ceiling on a Claude Managed Agents session, compare the new figure with the list cost the session has consumed so far. The lowered `max_list_cost` in the `budget` object has to stay above that consumed amount. If it matches the amount or falls under it, the beta Update Session endpoint (`POST /v1/sessions/{session_id}`) refuses the request and reports the reason `budget_not_raised`.